# Seamless plugin for Claude: questions and answers

**I saw something called Seamless in the Claude marketplace. What is it supposed to do?**

Seamless is a plugin in the Claude marketplace on claude.com, where it carries the tagline "Find leads and automate outreach". Its listing is aimed at B2B (business-to-business) sales work. The listing's own pitch is "Your entire sales pipeline, running inside Claude", and it describes Seamless.ai as connecting three activities for B2B companies: prospecting, outreach and campaign management. Those descriptions are the listing's claims about the product. The page also shows an "Add to Claude" link and a list of the plugin's tools, which cover campaigns, lists, saved searches, email drafts, templates and tasks.

**Our team runs multi-step outreach campaigns. Am I right that the Seamless plugin only handles a campaign as a whole, with nothing for individual steps?**

That's mistaken. The Seamless listing in the Claude marketplace names tools at both levels. Three are named for campaign steps: `create_campaign_step`, `delete_campaign_step` and `execute_campaign_step_action`.

Six more are named for campaigns themselves:

- `create_campaign`
- `clone_campaign`
- `delete_campaign`
- `add_contacts_to_campaign`
- `execute_campaign_action`
- `get_campaign_metrics`

That makes nine campaign-related tools in total. The create, delete and execute-action names appear in both groups, while the cloning, contact-adding and metrics tools are listed only under campaign names.

**Seamless plugin: saved searches and lists, supported?**

Yes, both appear among the tools that the Seamless plugin for Claude lists. For lists there are three names: `create_list`, `delete_list` and `get_lists`. Saved searches have two: `create_saved_search` and `delete_saved_search`. The listing also includes `get_my_companies`, the one tool whose name refers to companies. Note the spelling when looking these up, since `get_lists` is plural while `create_list` and `delete_list` are singular. The marketplace page gives the tool names alone, without parameters or descriptions.

**I'm new to this and mostly care about the writing and follow-up side of sales. A colleague told me Seamless in Claude has tools for email drafts, templates and tasks. Is she right?**

She is. The Seamless plugin's marketplace listing names seven tools across those three areas. Email drafts are covered by `create_email_draft` and `get_email_draft`. Templates have `create_template` and `delete_template`. Tasks get three tools: `create_task`, `delete_task` and `execute_task_action`. The pairings differ slightly by area. Drafts are listed with a create tool and a get tool, templates with a create tool and a delete tool, and tasks with create, delete and execute-action tools.

**Does the Seamless plugin have anything named for credits or account activity, or is it all creating and deleting things?**

It isn't all create and delete. Two of the tools in the Seamless plugin for Claude match what you're asking about: `get_credits` and `get_activity_feed`. They sit among six listed tools whose names begin with `get_`, the others being `get_campaign_metrics`, `get_email_draft`, `get_lists` and `get_my_companies`. The Seamless listing in the Claude marketplace presents `get_credits` and `get_activity_feed` by name only, so it doesn't spell out what the credits count or which events the activity feed contains.